Passing thinking blocks back unchanged keeps Claude's prompt cache intact, provided the receiving model can read them. The opposite case costs cached messages but spares cached tools and system content: a block that isn't preserved on a request gets removed by the Claude API, and the prefix differs on that request from that point forward. Prompt caching's invalidation rules call this case dropped thinking blocks.